**We export Claude Code telemetry through a proxy to a collector that uses mutual TLS. Which releases made that setup possible?**

Two releases are relevant. Claude Code 1.0.126 (September 26, 2025) added mTLS support for HTTP-based OpenTelemetry exporters. Proxy support followed in 2.0.17 (October 15, 2025), when OpenTelemetry gained support for `HTTP_PROXY` and `HTTPS_PROXY`. Of the two, 2.0.17 is the later, so that is the version to compare against.

Each release had another change worth knowing. In 2.0.17, `CLAUDE_CODE_DISABLE_NONESSENTIAL_TRAFFIC` started disabling release notes fetching too. In 1.0.126, the `/context` command was enabled for Bedrock and Vertex.